`user.custom_tool_result` returns a custom tool's output in Claude Managed Agents (beta) and identifies the call through `custom_tool_use_id`. Its counterpart for permission requests is `user.tool_confirmation`, which identifies the call through `tool_use_id`:

```json
{"type": "user.tool_confirmation", "tool_use_id": "sevt_01XYZ...", "result": "allow"}
```

When the call was made by a subagent, meaning an agent in its own session thread, your client posts the event and the server routes it to the correct thread automatically.